`isinstance(x, anthropic.Stream)` returns `False` for an object produced by `client.messages.stream()` once a project runs the `anthropic` Python SDK 1.x. The async form, `isinstance(x, anthropic.AsyncStream)`, changed in the same way. Version 0.x carried a compatibility shim that let these checks match streaming-helper objects, and 1.x removed that shim together with its `DeprecationWarning`. This is a breaking change, so every such check that was written to recognise the helper's objects needs editing during the upgrade. The classes to test for are `anthropic.lib.streaming.MessageStream` and `AsyncMessageStream`.